A data analyst's export job runs for a long time, and the colleague building her MCP tool wants a bar in the chat that shows how far along it is. The progress template in the `build-mcp-app` skill (`mcp-server-dev` plugin, anthropics/claude-plugins-official) updates through `app.ontoolresult`. That handler fires when the job completes; intermediate updates arrive through the same handler only if the server streams them. The state carries `progress`, `total`, an optional `message` and `done`:

```js
app.ontoolresult = ({ content }) => {
  const state = JSON.parse(content[0].text);
  if (state.progress !== undefined) {
    label.textContent = state.message ?? `${state.progress}/${state.total}`;
    fill.style.width = `${(state.progress / state.total) * 100}%`;
  }
  if (state.done) {
    label.textContent = "Complete";
    fill.style.width = "100%";
  }
};
```

The bar's width follows `progress / total`, the label falls back to a count when there is no message, and `done` shows "Complete". Before any update, the label reads "Starting…".